For a postmortem, a developer at a parking app company tries to list every Claude request affected while their review service was down. The Activity Feed shows a single Inference hooks entry where hundreds were expected.

The service is an AI security server for Inference hooks, a Claude Enterprise-only feature, and its outage tripped the circuit breaker. Sustained webhook failures attributable to the server (timeouts, non-200 statuses, bad bodies, an unreachable endpoint) cause the trip. Enforcement then stops, Anthropic stops contacting the server apart from recovery checks, and the organization's failure handling setting applies to every request.

Each trip produces one `inference_hooks_circuit_breaker_tripped` activity. No per-request Inference hooks activities are recorded while the breaker is tripped, so that entry is the feed's only record of the window. The postmortem can cite the trip, but the feed holds no request-by-request list for that period.